**The GoCardless Plugin for Claude: An Overview**

Among the plugins in the Claude marketplace on claude.com is one named GoCardless, found at https://claude.com/marketplace/plugins/gocardless. Its listing sums up the purpose in one line: "Build GoCardless payment API integrations." An integration here means the code that connects a developer's own application to the GoCardless payment API. The plugin offers what the listing calls "intelligent, context-aware guidance" for that work, and the developer receives this guidance directly from Claude.

The listing also refers to the plugin as "the GoCardless MCP" and describes the knowledge behind it as comprehensive. Four subjects are named:

- API endpoints of GoCardless
- Integration patterns
- Webhooks
- Code samples

In the listing's words, this knowledge extends "across all supported languages." The description of the coverage as comprehensive is the listing's own claim about the plugin.

Two tools come with the plugin, and their identifiers are written in lowercase with underscores:

```
integrate_with_gocardless
read_gocardless_resource
```

Both names contain the word `gocardless`. One begins with `integrate_with` and the other begins with `read` and ends with `resource`. The marketplace page shows them under the heading "Tools", below the plugin's description and the "Add to Claude" link, which opens in a new tab.